**Q: Zoom Calendar free/busy lookup is a POST, not a GET, yes? Also, where do colors come from?**

Yes, it is a POST. The Calendar reference in the partner-built Zoom plugin (anthropics/knowledge-work-plugins) lists POST `/calendars/freeBusy` (`Queryfreebusy`) as the Zoom Calendar API operation that queries free/busy information for a set of calendars. Colors come from GET `/calendars/colors` (`Getcolor`), which returns the color definitions for calendars and events.

```
POST /calendars/freeBusy   Queryfreebusy
GET  /calendars/colors     Getcolor
```

Each of these is the only operation under its tag, freebusy and colors respectively. Neither path contains a `{calId}` placeholder.